Imagine a teammate enables a federation rule in an additional workspace, outside Terraform. If a `terraform apply` runs next, your chance to see that change with a refresh-only plan is gone. If nothing has been applied in between, `terraform plan -refresh-only` shows it. Users of `anthropics/anthropic`, Anthropic's Terraform provider, should run that command on a schedule, the same one used for `terraform plan`.